Some Claude Code users want Claude's file changes confined to the working directories no matter which permission mode a session is in. Release 2.1.314 (October 30, 2026) answered that need with a setting under which the Write tool, the Edit tool and the NotebookEdit tool turn down paths beyond those directories in all modes. The setting sits under `permissions`, and its full name is `permissions.blockWritesOutsideWorkingDirectories`.